**Quick one. The MCP tunnel client, not setup, logs `certificate signed by unknown authority`. Should I be replacing the tunnel's CA in Claude Enterprise?**

Look at your forward proxy instead. For the tunnel client, this error is resolved through the forward proxy setup instructions for MCP tunnels. Begin at the step **Choose what the forward proxy inspects** and continue from there. When you arrive at **Continue the deployment**, pick the case for a running stack.

You were right to note which component logged it. The setup component can report the identical message, and it sends you to the same starting step, but at **Continue the deployment** it needs the case for a failed setup.